**Q: If my agent polls an MCP server for new events, does the model have to make a tool call every time? That sounds like a lot of model calls for mostly empty answers.**

The model doesn't do the polling. In the MCP Events extension (SEP-3415, Final, created 2026-10-05), `events/poll` is a protocol-level operation run by the client SDK, not an LLM tool call. The loop looks like this:

```text
request:  events/poll {name, arguments, cursor}
response: {events[], cursor, truncated, hasMore, nextPollMs}
```

The SDK repeats the call at the interval the server recommends in `nextPollMs`, passing back the returned `cursor`. When `hasMore` is `true`, it should poll again immediately instead of waiting. The LLM is invoked only when `events[]` is non-empty, so empty polls never reach it.